`project_id` is an argument of `AnthropicVertex`, the client class that the Anthropic Python SDK provides for calling Claude through Google Cloud's Vertex AI. Its value must be your actual Google Cloud project ID. Example code often shows a placeholder:

```python
from anthropic import AnthropicVertex

client = AnthropicVertex(region="global", project_id="your-project-id")
```

The string `"your-project-id"` has to be replaced before you make requests. To look up the real value, open the Google Cloud Console and check its project selector.